**Always allow for Microsoft 365 write tools on an SSH host**

**Always allow**, the choice on an MCP tool's approval prompt, is kept on an SSH host for some of the built-in Microsoft 365 connector's write tools in Claude Desktop on 3P. This holds in Code sessions on Claude Desktop 20.24353.0 or later. It covers those write tools that offer the choice, in addition to the tools of `managedMcpServers` servers whose approvals the app already keeps from version 20.10192.0.